**Briefing: the downtime record fields that carry real weight**

The downtime record contract (version 3) in the claude-for-manufacturing plugin governs what the `breakdown-diagnosis` skill passes to `daily-production-report` in Chain 4. It singles out three fields, and a fourth explains the third.

**`safety_flagged`.** This boolean is required and defaults to nothing. `breakdown-diagnosis` must surface a safety implication ahead of any diagnosis, and the same ordering has to survive the handoff. A safety-critical stoppage therefore cannot appear in the production report as an ordinary line ranked by minutes. `daily-production-report` leads with it.

**`duration_minutes`.** While the machine is still down and `ended_at` is null, this field is null as well. It is never computed as zero. In a log sorted by minutes, a zero would put an ongoing outage in last place, which the contract calls "exactly backwards". The contract describes the rule as the plugin's `absent-is-not-zero.md` applied to one field.

**`diagnosis_state`.** The required enum takes `advisory`, `technician_confirmed` or `superseded`, and its job is to keep advice labelled as advice. Chain 4 pauses at a human working a physical machine, and the diagnosis is advisory throughout. A report that presented an unconfirmed leading cause as the reason for the stoppage would be asserting something no one verified.

**`technician_step`.** Also a required enum, it says why a diagnosis is still advice. `confirmed` means the technician came back and confirmed or corrected the cause. `pending` means the chain paused and is waiting. `skipped` means no technician step happened, as in a test, a demo, or a record folded in straight away. The report and the dashboard state which case applies.